`release` is a top-level value that both Helm charts of self-hosted Claude Managed Agents need before they accept `helm upgrade`. It holds the release's version, the same one used to tag your images:

```yaml
release: 1.2.3
```

The line first goes in `cma-server-values.yaml` for the server chart. Copy it from there into `cma-values.yaml`, because the sandboxes chart refuses an upgrade without it in the same way.